**We auto-merge dependency updates when only the minor number changes. Any reason to exclude Anthropic's Rust SDK from that rule?**

There is a reason: the `anthropic` crate, Anthropic's official Rust SDK for the Claude API, is in beta. While it carries that status, a minor release is allowed to change the interface. Going from 0.1 to 0.2 is exactly the kind of step where that can happen, so calls that compile today might need edits afterward.

Handle those bumps as upgrades that someone reviews, and build and test the project on the new version before merging. To see what the installed version offers, open its source under `~/.cargo/registry/src/`, where `api.md` lists every method.